**Self-test: six questions on Claude's effort parameter**

Effort is the Claude Platform setting for how many tokens Claude spends on a response. Its levels are `low`, `medium`, `high`, `xhigh` and `max`.

**1. A request to Claude Sonnet 4.6 needs more than `high`. Which level is available?**
Only `max`. Claude Sonnet 4.6, Claude Opus 4.6 and Claude Mythos Preview support `max` but lack `xhigh`. Claude 4.7 and later models support both, and no other model supports `max`.

**2. Claude Sonnet 5.6 underperforms at its default. What comes next?**
Its default is `medium`, which is also the level to set explicitly at the start. Try `high` and `xhigh` before `max`, since `max` can consume many more tokens on Claude Sonnet 5.6 for no gain. Going the other way, `low` uses fewer tokens, but the model checks its work less.

**3. Does `low` effort make `thinking: {"type": "disabled"}` valid on Claude Opus 5.6?**
No. That value returns a 400 error at all effort levels. Leave out the `thinking` field (`Thinking` in C# and Go).

**4. Where does effort go in Managed Agents?**
Set `effort` on the agent's model object or in a session's model override. If it's absent, a default applies, and for some models it differs from the Messages API default.

**5. Should Claude Mythos 5.2 run at `max` routinely?**
No. As with Claude Fable 5.2, `max` is reserved for measuring the ceiling and for rare tasks where time and tokens don't matter. It ignores token cost, runs slower and costs more than `xhigh`, often for little gain.

**6. Is effort a beta feature?**
It is stable on the Claude API, Claude Platform on AWS, Amazon Bedrock (bedrock-runtime included), Claude Models on Google Cloud (Anthropic managed and Google managed) and Microsoft Foundry. It is eligible for zero data retention (ZDR), with restrictions for Covered Models.